**The SIL Open Font License in Anthropic's skills repository**

Anthropic's anthropics/skills repository on GitHub holds skills for Claude, which are folders of instructions, scripts and resources that Claude loads for specialized tasks. Its THIRD_PARTY_NOTICES.md file gives attribution notices for third-party software that may be contained in portions of the product. For the fonts it lists, among them IBM Plex Mono, JetBrains Mono, Geist Mono, Lora and Work Sans, the file reproduces the SIL Open Font License (OFL) Version 1.1, dated 26 February 2007.

The OFL opens with a preamble that names three goals. It aims to stimulate worldwide development of collaborative font projects, to support the font creation efforts of academic and linguistic communities, and to provide "a free and open framework in which fonts may be shared and improved in partnership with others."

Two definitions fix what the license covers. "Font Software" is the set of files that the Copyright Holder(s) release under the license and clearly mark as such. That set may include source files, build scripts and documentation. "Original Version" is the collection of Font Software components in the form that the Copyright Holder(s) distributed.

The grant itself is broad. Any person who obtains a copy of the Font Software receives permission, free of charge, to use, study, copy, merge, embed, modify, redistribute and sell it, and the permission extends to both modified and unmodified copies. Five numbered conditions limit the grant. They deal with selling the fonts alone, bundling them with software, reserved names, the use of contributors' names, and the license under which the fonts are distributed.